The authentication history page in the Claude Console, at `platform.claude.com/keys/workload-identity?tab=history`, shows the deny reason for a failed Workload Identity Federation exchange. It matters because the API response can be opaque: a `401` `authentication_error` whose message is `Authentication failed`. For SPIFFE workloads that get their tokens from SPIRE, the most common SPIRE-side cause is that SPIRE Server's `jwt_issuer` setting differs from the URL registered with Anthropic as the federation issuer.